**Our usage dashboard reads `usage` from auto-resumed responses. Is that number always the whole story?**

It is when a single model served the turn. When the Claude SDK automatically resumes a turn under Resumable Messages (the beta feature behind the `resumption-2026-10-08` header), `usage` is the total of the turn, not just of its final request, so your dashboard has nothing to add up.

The exception is a turn served by more than one model. In that case `usage` covers only the last model, and a dashboard reading it alone would miss the rest. Read `usage.iterations` for those turns, because it covers all the models that served the turn.